Days instead of months is the deployment timeline for sophisticated AI applications that Anthropic's Snowflake case study says customers can reach. For global deployment and access, the case study points to a feature called cross-region inference. Both items appear on its list of what Snowflake enables customers to do with Cortex Analyst, the Snowflake product that integrates Claude.